**Questions and answers: how the Claude for Manufacturing plugin preserves an existing plant profile**

The Claude for Manufacturing plugin keeps each plant's setup in a config profile, a Markdown block headed `## Plant context`. Its `onboarding` skill defines the format in `config-profile.md`, the contract that all twelve of the plugin's skills are built against. These answers cover how much of an existing profile gets altered after the first setup.

*Does changing one setting reset the others?*
No. The contract's rule is that a reconfigure, meaning a later update to the setup, never wipes configuration unrelated to the change. Its first example is a new shift pattern, an edit confined to a single site block.

*What happens when more documents turn up after setup?*
During onboarding the skill takes a drop of whatever documents the plant has to hand, so that it asks only what they don't answer. A user can add to them later by saying "here's more". The additional documents become new rows under `### Documents read at setup`. Beyond those rows, they affect only the values that they were confirmed to change.

*What if the profile was written under an earlier schema?*
The profile carries a `Profile version` field that identifies its schema. When a skill reads an older version, the contract has it fill just the fields that it needs. The remaining content of the profile stays as it was.

*Can a plant rename the headings to suit itself?*
It cannot. Skills find their values by heading match, so the contract states that the headings and field names are not editable per plant.